Imagine a Python service whose Anthropic SDK client already has logging middleware, and a developer who wants the status code printed for one call only. Other calls should keep running just the logging middleware. A copy of the client with the extra function handles that call, running both functions. Closing that copy is a mistake, since it uses the same HTTP client as the original. The method that makes the copy is `with_middleware()`.

```python
def show_status(request, call_next):
    response = call_next(request)
    print(response.status_code)
    return response


client.with_middleware(show_status).messages.create(
    model="claude-opus-5-6",
    max_tokens=1024,
    messages=[{"role": "user", "content": "Hello, Claude"}],
)
```